A vending-machine company plans its restocking routes with a Python script, and Claude adjusts that script whenever a new site is added. The developer's routine ends the moment the edited file is saved, so nobody learns whether it runs until the drivers ask for their lists.

The edits arrive through the text editor tool (`str_replace_based_edit_tool`), the client-side tool with which Claude views and modifies files in the developer's environment. The recommended follow-up to a modification is verification: run the tests, or confirm some other way that the code behaves as expected. For a Python file, parsing it with `ast.parse` is a simple check that catches syntax errors:

```python
import ast

with open(file_path, "rb") as f:
    ast.parse(f.read(), file_path)
```

A successful parse confirms the syntax only, so the company's route tests remain the check on behavior.